Twelve tools make up the set offered in the Claude marketplace for interacting with the NotePlan app on macOS. They are `noteplan_get_notes`, `noteplan_manage_note`, `noteplan_edit_content`, `noteplan_paragraphs`, `noteplan_search`, `noteplan_folders`, `noteplan_filters`, `noteplan_eventkit`, `noteplan_memory`, `noteplan_ui`, `noteplan_plugins` and `noteplan_themes`. All of them belong to a single MCP server, which is listed as the plugin Noteplan at claude.com/marketplace/plugins/noteplan.